# Code review: a Python roster script for the Claude Compliance API

This submitted function uses the `requests` library to call List organization users, the Claude Compliance API endpoint that returns an organization's current members.

```python
import base64
import requests

def list_members(org_uuid, key):
    url = f"https://api.anthropic.com/v1/compliance/organizations/{org_uuid}/users"
    headers = {"Authorization": f"Bearer {key}"}
    body = requests.get(url, headers=headers, params={"limit": 5000}).json()
    print("resume at", base64.b64decode(body["next_page"]))
    return body["data"]
```

**The page size is out of range.** The `limit` query parameter has a minimum of 1 and a maximum of 1000. Use 1000 or less, or omit it and get the default of 500.

**The pagination token is being decoded.** `next_page` is an opaque token, a string to hand back unchanged as the `page` query parameter. Its format may change without notice, so decoding it is unsafe. It can also be null, which this code doesn't handle.

**Only one page is read.** The function returns after a single request and drops any remaining members.

**The version header is missing.** The endpoint lists two headers, both strings: `anthropic-version` and `x-api-key`. Only `x-api-key` is marked optional, so add `anthropic-version`.

The revised function fixes all four points:

```python
import requests

def list_members(org_uuid, key):
    url = f"https://api.anthropic.com/v1/compliance/organizations/{org_uuid}/users"
    headers = {
        "anthropic-version": "2026-10-21",
        "Authorization": f"Bearer {key}",
    }
    params = {"limit": 1000}
    members = []
    while True:
        body = requests.get(url, headers=headers, params=params).json()
        members.extend(body["data"])
        if not body["has_more"]:
            return members
        params["page"] = body["next_page"]
```